**Choosing a Claude Code plugin for C, C++, C# or Swift**

Swift developers get the language server binary `sourcekit-lsp` with the Swift toolchain, and the code intelligence plugin that connects it to Claude Code is `swift-lsp`. C# work calls for the .NET tool `csharp-ls`, paired with the plugin `csharp-lsp`; the binary name and the plugin name differ by one letter. For C and C++ code, the binary is `clangd` and the plugin is `clangd-lsp`. With either half missing, the setup for a terminal session is incomplete.